The endpoint that failed decides how you verify an upload in the Claude Platform Plugins API. With Create a plugin, you send the create a second time and treat the response as the answer. With Create a version, you list the plugin's versions and compare them with the `latest_version_id` that you recorded before uploading. Choosing the right method matters because no endpoint accepts an `Idempotency-Key`, a repeated upload can store the same files twice, and a single version cannot be deleted.